A file listing with the current time and a size greater than zero is the expected result of storing a new connect token on a Docker Compose host of an MCP tunnel in Claude Enterprise. The command runs in the deployment directory:

```bash
(
  sudo -v && printf 'Connect token: ' && read -rs TOKEN; echo
  [ -n "$TOKEN" ] && printf %s "$TOKEN" |
    sudo install -m 0400 -o 65532 -g 65532 /dev/stdin data/connect-token &&
    sudo ls -l data/connect-token
)
```

The old token is overwritten, so it must already be in your secrets manager and remain there until revocation. The file that receives the token is `data/connect-token`.